**What's inside one of Claude's competitor battlecards, and could a rep really use it mid-call?**

Claude structures a battlecard for quick reference during sales calls. The center of the card can hold five tabs:

- Vulnerabilities: the competitor's weak points, with questions that expose them.
- Talk tracks: positioning lines in exact wording.
- Discovery questions: for example, "Can you restore files in-app?"
- Objections: the objection a rep will hear, what to say, and proof points to cite.
- Positioning: ways to reframe the competitor's claims.

A sidebar can add red flags that signal when to walk away from a deal, such as no timeline, purely feature-driven decisions or zero dissatisfaction with the incumbent. It can also show win metrics, the success rates when reps use the battlecard.